**Q: Is building a timer and trigger worth the engineering effort, or will one static instruction speed up my Claude Opus 5.6 agent's tests and builds equally well?**

The trigger saved more time in Anthropic's testing. The reminder in question begins:

```text
One of your commands was slow. From now on, make slow commands finish sooner.
```

Delivered to Claude Opus 5.6 as a system message after a slow command, it reduced average time by about 15 percent, with similar quality and slightly higher cost. The same text placed in the system prompt saved about 8 percent.

The trigger itself is small: send the system message whenever a command runs longer than 15 seconds, at most once per minute, and leave each copy in the conversation history.